**Each of our customers has their own server address, and they type it in when they connect our Claude connector. Will file uploads and downloads work?**

They won't. When every customer enters their own URL, for instance through a **URL pattern** on your Connectors Directory listing, Claude doesn't transfer files for that connector.

File transfers, which let a tool on your remote MCP server receive files from Claude or return files to it through the experimental `io.modelcontextprotocol/files` extension, need a listing set up in one of two ways: a single server URL that all users connect to, or a fixed set of addresses listed under **Multiple URLs**. To support files, your listing has to use one of those two setups rather than customer-entered addresses.